**Allow for all scheduled runs** is the standing approval that Claude Desktop on 3P can offer in the Claude tab when a scheduled task calls an MCP tool. In the Code tab, the matching option reads **Always allow**. The approval prompt can show it for a tool that has no entry in the administrator's `toolPolicy`. Once the user chooses it, later runs of that task use the tool without asking.